**Q: I'd love to show users "Searching for..." with the actual query while Claude streams. The start event just gives me `"input":{}`, though. Where does the query come from?**

It comes in pieces. In a Claude Messages API stream, the web search call is a `server_tool_use` block, and its query arrives through `content_block_delta` events whose delta type is `input_json_delta`. Each delta has a `partial_json` string, and the first one can be empty:

```sse
event: content_block_delta
data: {"type":"content_block_delta","index":1,"delta":{"type":"input_json_delta","partial_json":""}}

event: content_block_delta
data: {"type":"content_block_delta","index":1,"delta":{"type":"input_json_delta","partial_json":"{\"query"}}
```

Concatenate the fragments in order. They can break mid-word, as `" NY"` followed by `"C to"` does in a `claude-opus-5-6` example. By the block's `content_block_stop` event, the joined string is complete JSON, such as `{"query": "weather NYC today"}`, and you can display the query.